The second company in the world to release a conversational AI product powered by Claude did so in mid-2023, by the account in Anthropic's customer story. That company was Tidio, which has Poland as its local market and focuses its customer service platform on e-commerce. Tidio's AI agent built on Claude goes by the name Lyro.